`push.py` belongs to the dev loop tooling in `buddy/scripts/`, documented by the `cardputer-buddy` skill in Anthropic's cwc-makers plugin. It pushes a subset of files to a Cardputer-Adv over USB-serial. The command below sends `apps/snake.py`, with `<PORT>` standing for the port that `detect.py` last reported:

```bash
python3 buddy/scripts/push.py --port <PORT> --files apps/snake.py
```